A freelancer is writing a booking tool for music tutors. After a tutor connects a Zoom account, the tool should list that tutor's meetings and create new ones. She asks how to address the signed-in tutor in the request path without supplying an identifier.

In the Zoom API, replacing `userID` with `me` targets the user associated with the access token. The zoom-oauth skill of the partner-built Zoom plugin, kept in anthropics/knowledge-work-plugins, calls this the Me Context and lists three endpoints. `/v2/users/me` accepts GET and PATCH, `/v2/users/me/token` accepts GET, and `/v2/users/me/meetings` accepts GET and POST. Her tool would use the last one for meetings, and a simple call to the first looks like this:

```bash
GET https://api.zoom.us/v2/users/me

Headers:
Authorization: Bearer {ACCESS_TOKEN}
```

The token in the header decides which tutor `me` refers to.